Large datasets are the case for which the Bio-Research plugin's scvi-tools environment guide recommends GPU acceleration, obtained with `pip install torch --index-url https://download.pytorch.org/whl/cu118`. That step belongs to a short sequence: `conda create -n scvi-env python=3.10` builds the environment, `conda activate scvi-env` enters it, `pip install scvi-tools` adds the library, and `pip install scanpy leidenalg` brings in common dependencies. Together these commands make up Option 1, the Conda install, which Anthropic's guide recommends among the four it lists.